# When company defaults collide with the EFS storage template

An internal provisioning tool may apply house settings to every bucket and key it creates. That needs attention when the tool builds Amazon S3 resources for customer-owned storage in Enterprise Frontier Safeguards (EFS), a Claude Platform beta, because those resources have to follow the CloudFormation template from the Claude Console's **Connect storage** dialog. Suppose a tool has the following four habits.

**It adds a cleanup rule to each bucket.** Turn that off. The bucket takes the template's lifecycle rules and no others. **Test setup**, the Console's check, fails on another rule that expires objects, and also when a required rule is missing.

**It attaches a standard key policy.** Use the template's policy. Besides giving your account administration of the key, it permits Amazon S3 to call `kms:GenerateDataKey` for this account and bucket so that S3 Inventory can deliver daily reports. The key itself must be symmetric and single-region, with rotation on, in the bucket's AWS account and region. **Test setup** won't flag a wrong key policy or rotation setting, since it only confirms that Anthropic can use the key through Amazon S3.

**It writes its own bucket policy and skips inventory.** Both differences can get past the test. It examines just two bucket policy statements, the ones that refuse other setups' roles, and doesn't look at S3 Inventory configurations. Compare the rest of the bucket policy, the inventory configurations, and the key's policy and settings with the template yourself.

**It copies text verbatim.** The template's `${…}` placeholders need your own values in their place. Where a partition is called for, the value is `aws`.